**`--effort`, the Shift shortcuts, and Remote Control**

`--effort`, `Shift+Up` and `Shift+Down`, and the Remote Control effort control each set Claude Code's effort level for one session only. The flag takes a level name at launch:

```bash
claude --effort high
```

The shortcuts move one level up or down from the prompt input. They need v2.1.311 or later with feature flags fetched on a subscription or API key, v2.1.354 or later and a supported model on cloud providers, and are unavailable on a Claude apps gateway. In a Remote Control session, you pick a level on a connected phone or browser, which requires v2.1.234 or later.